What makes the ultra-lean startup model structurally possible, in Anthropic's argument, is three tools that feed one another at the Launch stage, with the output of each serving as input to the other two. Building the product falls to Claude Code, building the surrounding company falls to Claude Cowork, and Claude helps operationalize the knowledge about both product and organization. Anthropic makes this case in "The Founder's Playbook: Building an AI-Native Startup," which says all three forms of Claude are fully in use by then.